# Worked example: a coordinating mod in Claude Code meets an interruption

Suppose a mod, running in Claude Code v2.1.304 or later, has spawned a subagent, started a monitor, and scheduled two jobs with CronCreate: a one-time reminder and a recurring check.

**Before the interruption.** The subagent has finished, and the mod resumes it with a message. `$.session.send` delivers plain text the way the SendMessage tool does. For a subagent or agent team teammate, `to` is `{ agentId }` with an id from `$.agent.list()`. Another of the user's sessions would take `{ sessionId }`, and a reply to a received message would take the string address it came from.

```javascript
// agentId came from $.agent.list()
const sent = await $.session.send({ to: { agentId }, text: 'Check the remaining files.' })
if (!sent.isDelivered) $.ui.toast('Not delivered: ' + sent.reason)
```

The check matters because the call resolves in both cases: `{ isDelivered: true }` once queued, `{ isDelivered: false, reason }` when nothing went out. Here it is queued.

**The user presses Esc and walks away.** Four things happen before they type again:

1. The resumed subagent finishes, and its finish notice waits.
2. The one-time reminder comes due and starts no turn.
3. The recurring check comes due, starts no turn, and loses that run.
4. The monitor goes on running and raises an event, which Claude Code drops.

**The user sends a message.** The finish notice now reaches the conversation, the one-time job runs, and the recurring job continues on its schedule. None of those three needs any action from the mod. The monitor's event stays dropped, and nothing the mod does can change that.